**Is there a `read_only` setting for agents in Claude Managed Agents? A colleague's "Web researcher" is described that way.**

That worker is read-only because of its tool configuration. Its `agent_toolset_20260401` toolset is disabled by default, and exactly five tools are switched back on: `read`, `glob`, `grep`, `web_fetch` and `web_search`. Everything else in the toolset stays off. This is the `tools` argument passed to `client.beta.agents.create` in the Python SDK (Managed Agents is in beta):

```python
tools=[{
    "type": "agent_toolset_20260401",
    "default_config": {"enabled": False, "permission_policy": {"type": "auto"}},
    "configs": [{"name": n, "enabled": True}
                for n in ("read", "glob", "grep", "web_fetch", "web_search")],
}]
```

The words "read-only" in the agent's `description` summarize that setup. The restriction is useful in a multiagent session, where all agents share one container and filesystem.